**We're in the Cyber Verification Program. Safe to flip Google's data settings for EFS?**

*Our setup checklist for Enterprise Frontier Safeguards on Google Cloud says to disable retention and sharing. I'm new here and don't want to break anything.*

Hold off until you've asked your Anthropic account team. Any organization that uses the Cyber Verification Program has to check with them before it changes Google's data retention setting or its data sharing setting for Claude models.

You may have nothing to change at all. A new Google Cloud project starts with both settings off, so a platform setting up Enterprise Frontier Safeguards (EFS, in beta, or Preview in Google's terms) on new projects skips this step. EFS still needs both settings off in every linked project.